The browser use tool for Claude is declared as `browser_toolset_20260801` and follows standard tool use pricing. With default members, the declaration adds about 6,600 input tokens to a request, covering the member tool definitions plus the tool use system prompt. Claude Sonnet 5 sees about 6,670 tokens, and the other supported models about 6,610. The toolset also has four optional members, which together add about 880 tokens when all are enabled. Disabling members with `configs` brings the count down.